An apprentice developer browsing a repository notices neat version labels on the releases of a CI check that she wants to use. She asks her mentor why those labels exist if she is supposed to paste a long hash into her workflow instead.

The check is validate-plugins, a GitHub Action in anthropics/claude-plugins-community that validates Claude plugin marketplace repositories, and its release tags are named `validate-plugins/vX.Y.Z`. Its RELEASING.md file answers her directly: "The tag exists for human reference only. The `uses:` line takes the SHA."

A tag is a mutable ref, so it is ruled out for pinning. RELEASING.md explains that a mutable ref means anyone who can push to the repository can run arbitrary code in every consumer's CI. She reads the tag as a label for people and writes the full commit SHA in her workflow:

```yaml
- uses: anthropics/claude-plugins-community/.github/actions/validate-plugins@<full commit SHA>
```